Viewing a raw video file captured through the Zoom Video SDK for Linux means giving ffplay the pixel format and the frame size. The partner-built Zoom plugin's Linux guide shows this command:

```bash
ffplay -f rawvideo -pixel_format yuv420p -video_size 640x360 output/video/video.yuv
```

The `640x360` value is not fixed, and the guide says to change it as needed. The `yuv420p` value reflects the format of the captured frames, which is YUV420P.